**Recovering plugin options and secrets after a marketplace take-over in Claude Code**

Plugin options and secrets that were set aside when a managed marketplace took over from an undeclared source stay that way until `claude plugin restore-set-aside` is run. Saved data follows a different rule and is set aside for `cleanupPeriodDays`. Both rules came with Claude Code 2.1.321 on November 9, 2026. That release also blocked adding a declared marketplace name from another source, hid entries from elsewhere, and reinstalled listed plugins from the declared marketplace. The setting behind all of this is managed `extraKnownMarketplaces`.

```
claude plugin restore-set-aside
```